The Zoom plugin's Windows Video SDK guide, `windows-message-loop.md`, gives one fix for Zoom Video SDK callbacks that don't fire: add a loop of `PeekMessage`, `TranslateMessage` and `DispatchMessage` on the same thread that calls `joinSession()`. The guide says of this loop, "This is NOT optional." The core of the loop looks like this:

```cpp
MSG msg;
while (PeekMessage(&msg, NULL, 0, 0, PM_REMOVE)) {
    TranslateMessage(&msg);
    DispatchMessage(&msg);
}
```